**Givebutter app for Claude: maintainer and authentication**

The Givebutter app for Claude is built and maintained by Givebutter, the company behind the fundraising and donor management platform of the same name. Its Claude marketplace listing says that authentication is handled securely through OAuth. The listing adds that the user stays in control of access and can disconnect at any time after linking a Givebutter account to Claude.